For two days, Amara's homework-reminder app for a tutoring company has refused to post anything to the tutors' Zoom chat. She signs a tutor in, gets a token, and sends it to `/v2/im/chat/messages`. She can't see what is wrong.

Her token and her endpoint belong to different integration types. The Zoom Plugin's Team Chat API Selection Guide states that most Zoom Team Chat implementation issues come from mixing user-type authentication with bot-type endpoints, or the opposite. A token from User OAuth belongs with the Team Chat API at `/v2/chat/users/...`, while `/v2/im/chat/messages` is the Chatbot API endpoint and goes with Client Credentials. Amara has two ways to line them up: keep the user login and call `/v2/chat/users/me/messages`, or keep the bot endpoint and obtain a token with the client_credentials flow.